**`budget_reached` across threads**

`budget_reached` is the stop reason that Claude Managed Agents (beta) uses for a pause at the session budget, the session's hard spend cap. In a multiagent session, all threads share that cap, but they do not all pause at the same moment. Each one pauses independently as the shared limit is reached. One thread may therefore already be paused at `budget_reached` while a second thread is still finishing the model request it had in flight.